Before a workshop, an instructor named Greta prepares a Terraform demo against a large memory store. She only needs a handful of entries on screen, and she wants to know whether leaving the limit blank is the same as asking for a small default.

It is not. The `anthropic_beta_memories` data source in the Anthropic Terraform provider (public beta) lists the memories in a store, and its optional `max_items` argument is a number that sets the maximum number of items to fetch. If `max_items` is unset or 0, all items are fetched. Setting it to 0 therefore does not mean fetching nothing.

```hcl
data "anthropic_beta_memories" "sample" {
  memory_store_id = "memstore_..."
  max_items       = 5
}
```

This block fetches at most five items into the read-only `items` list. Removing the `max_items` line would bring back everything in the store.